**Q: Started a conversation on a Fable or Mythos model. Which models can pick up its reasoning?**

The version decides it. Among Claude models with preserved thinking (the feature that determines which returned thinking blocks a model can use), the readers are these:

- Blocks from Claude Fable 5.2 or Claude Mythos 5.2 are read only by Fable 5.2, Mythos 5.2, and Claude Opus 5.6.
- Blocks from Claude Fable 5.1 or Claude Mythos 5.1 are read only by Fable 5.2, Mythos 5.2, Fable 5.1, and Mythos 5.1.
- Blocks from Claude Fable 5 or Claude Mythos 5 have those same four readers in this group.

Opus 5.6 thus keeps Fable 5.2's reasoning but loses Fable 5.1's. Stepping back from Fable 5.2 to Fable 5.1 also drops it for that request.